**Moving from Google sign-in to the emailed link in the Claude Console**

If you have logged in to the Claude Console with Google before and now want to rely solely on the emailed login link, you can revoke the access to your Google account. The entry to find and click in the list is named "Claude by Anthropic." From there, "See details" leads to the last step, which is clicking the "Stop using Sign in with Google" button.